Context editing prunes a Claude API agent's transcript by clearing two kinds of content: tool results and thinking blocks. Configurable thresholds decide when the clearing happens. No summary is written in place of what is cleared, which separates it from compaction, the pattern that condenses earlier context into a summary. Its reach is a single session, so it does not carry state from one session into the next.